**Q: How do I give a local Code tab session in Claude Desktop my own env vars?**

Put them in a saved local environment, an entry in the environment selector that records where Claude runs, available in the current layout.

1. Create one with **New environment**, then **Your computer** or **Local**. Or hover over an existing one and click the gear icon.
2. Select **Environment variables** and enter one `KEY=value` per line. Select **Done** if you see it.
3. Select **Create environment** or **Save**, then start a new session from that environment.

```
NODE_ENV=development
```

Only sessions started from that environment get the variables. For a variable that Desktop sets itself, such as `API_TIMEOUT_MS` or `ANTHROPIC_BASE_URL`, Desktop's value can replace yours. `PATH` and `CLAUDE_CONFIG_DIR` have their own instructions.